**Assessing helpfulness, completeness and safety with an extra API call**

To judge whether a response is helpful, safe, complete, good in quality overall or faithful to its instructions, a prompt evaluation can send the output to another AI model in one more API call and have that model assess it. Claude Academy's course on Claude with Google Cloud's Vertex AI calls this a model grader. The course notes its tremendous flexibility and says it is often the easiest kind of grader to build.